Structured outputs address the failures that careful prompting leaves behind on Claude Platform: invalid JSON, missing fields, inconsistent types and other schema violations. The feature makes Claude's responses follow a specific schema supplied with the request. The benefit is greatest where code parses the answer, because one absent field is enough to break whatever step runs next.